Generic comments drawn from pre-written libraries, with "no real context or personalization," are what most teachers get from the basic applications they rely on. Teachers also have neither the time nor the proper tools to keep quality records of how their students perform. This assessment came from Owen Morgan, co-founder and CTO of Dolly, describing what his company discovered about the problem that its Claude-powered platform for UK teachers addresses.